**How to fill in an intake sheet before building an eval for a Claude app**

Four questions come before any test cases are collected. The sample answers describe a contract-review product built on Claude.

1. **Which flow gets a number first?** A flow is one use-case or feature. The product has a clause classifier, a summarizer and an agent loop. Each calls for its own inputs and its own grading, so write down a single one and resist building a grand unified benchmark. *Sample: the summarizer.*

2. **Where is the entry point?** Locate the function, endpoint or script that accepts a user input and produces the output that matters. Read enough of it to note five things: the model, the provider it calls, the system prompt, the tools, and the form of the output (text, JSON, a tool trajectory or a file). *Sample: an endpoint with one search tool that returns JSON.*

3. **What does a request carry besides the message?** Often a case is just a prompt string. It may also need attached files or images, user metadata or a profile, summarized memory of prior conversations, a conversation prefix, or a path to a docker image or workspace for an agent. No fixed schema applies; a case holds whatever the entry point consumes. *Sample: a prompt, a PDF and a user profile.*

4. **Does the flow read live external state?** Databases, search indexes and a customer's private documents all count. Reproducible results then require fixtures (fixed stand-in data) or a test instance. Ask at this stage, because whether these exist shapes every later design choice. *Sample: the search tool queries an index, and a test instance is available.*